**Credit token handling in the refusal fallback middleware**

The Claude SDKs' client-side refusal fallback middleware (beta) retries a refused request on a fallback model and, when the refusal came with a credit token, includes that token in the retry. It sends the token with `mode: "best_effort"`. The effect of that mode is that a token which fails does not make the retry itself fail.